`.env` holds the values of environment variables for the self-hosted Claude Managed Agents Compose stack, but a value there is not enough by itself. The server container receives a variable only if its name appears in the `environment:` list of the `cma-server` service in `docker-compose.yml`. After adding the name and setting the value, run:

```bash
docker compose up -d
```

A restart does not reread `.env`. Upgrades replace `docker-compose.yml`, so add the name to the new release's copy before starting that stack.